# The Delete Skill endpoint of the Claude API

The Claude API removes a Skill through a single HTTP request, `DELETE /v1/skills/{skill_id}`. The method is `DELETE`, and the last segment of the path names the Skill to remove.

That segment is the endpoint's only path parameter. A path parameter is a value placed inside the URL itself. Here it is called `skill_id`, it is a string, and it uniquely identifies the skill. An ID looks like `skill_01JAbcdefghijklmnopqrstuvw` in the example response, but the format and the length of skill IDs may change over time, so that shape is an illustration and not a fixed pattern.

Two request headers are listed for the endpoint, and both are optional strings:

- `anthropic-version`
- `anthropic-workspace-id`

When the deletion succeeds, the Claude API answers with a `DeletedSkill` object. The object has three fields:

| Field | Meaning |
|---|---|
| `type` | The type of the deleted object. For Skills it is always `"skill_deleted"`. |
| `skill_id` | The ID of the Skill that was deleted. |
| `id` | The unique identifier of the skill. This field is deprecated. |

The two identifier fields never differ, because `id` always carries the same value as `skill_id`. Since `id` is deprecated, a client that needs to know which Skill was deleted should read `skill_id`. The name `skill_id` therefore appears on both sides of the exchange: it is the path parameter in the request and the preferred identifier field in the response.